**I'd like to try Kane CLI Agent Tests on a side project, but I assume I have to sign up for an account first, and that it'll start launching browsers right away. Is that right?**

Neither assumption holds, according to the plugin's listing in the Claude marketplace. Kane CLI Agent Tests is local by default and needs no account. Real-browser runs with Kane CLI are an optional feature, and they stay off until you allow them. You can therefore use the plugin's testing skills on your repository without registering, and no Kane CLI real-browser run happens unless you have given permission for it.